An agent runtime, according to Anthropic's article "Don't let infrastructure slow down your agent build" (December 14, 2026), lets a team pin the agent's harness, package it in a container, and set a network policy with resource limits. Both the evaluation agent and the production agent should run there. In most enterprises the network policy sends outbound traffic through the company's egress proxy, which has to allow each host the agent calls. Claude Managed Agents is one option for teams that don't want to build a runtime themselves.